The Skills API on Claude Platform manages skills and skill versions through eight endpoints, all under the `/v1/skills` path. Four act on skills themselves, and four act on the versions that belong to a skill. Each group offers the same operations: create, list, get and delete.

```
POST   /v1/skills
GET    /v1/skills
GET    /v1/skills/{id}
DELETE /v1/skills/{id}
POST   /v1/skills/{id}/versions
GET    /v1/skills/{id}/versions
GET    /v1/skills/{id}/versions/{version}
DELETE /v1/skills/{id}/versions/{version}
```

In these paths, `{id}` stands for a skill's ID and `{version}` identifies one version of that skill.